**How does `stop-hook-nudge.sh` tell Claude Code to keep going? Exit code?**

It uses stdout rather than the exit code. This is the reference `Stop` hook script for Claude Code self-hosted environments, which are in public beta on Team and Enterprise plans, and it runs when Claude finishes responding. The script reads the hook's JSON payload from stdin. To nudge Claude to commit and push, it prints a JSON object of the form `{"decision":"block","reason":"..."}`, where `reason` holds the prompt. To let Claude stop, it prints nothing. The script runs `exit 0` in both cases. Here is the branch for uncommitted changes:

```sh
printf '{"decision":"block","reason":"There are uncommitted changes in the repository. Please commit and push these changes to the remote branch."}'
exit 0
```